**Q: Running Agent Battle in SOLO mode. What's behind `event server failed` and `tunnel failed`?**

SOLO mode is what the Agent Battle setup in anthropics/cwc-workshops uses when `EVENT_URL` in `.env.event` is empty: a local event server plus one quick-tunnel. The `/cwc-setup` playbook has an entry for each part.

For `event server failed`, read `/tmp/event-local.log`. The usual cause is that this install is missing:

```bash
(cd event && npm install)
```

`tunnel failed` occurs in SOLO mode only, and the playbook calls it a transient cloudflared issue. Re-run `./setup.sh`. If `/tmp/cloudflared` is missing or is a zero-byte file, the playbook says to delete it so that `tunnel.sh` downloads it again.